**A Claude Desktop deployment with no sign-in prompt**

No sign-in prompt ever appears for users in this kind of deployment. Their first launch consists of a welcome screen and one button click. The bearer token sits in the managed profile, and an administrator's rotation of that token is the only event that causes re-authentication. This is the user experience of Claude Desktop on 3P when the inference provider is Amazon Bedrock Mantle.